A security reviewer named Tomasz is reading through three automated pipeline steps and wants to know whether each one handles untrusted input in its own way or whether the rules live in one place he can audit. For the plugin marketplace CI actions in anthropics/claude-plugins-community, the rules are shared.

All three actions, `validate-plugins`, `bump-plugin-shas` and `scan-plugins`, reuse the same file, `validate-plugins/lib/common.sh`, for their safety predicates. Those predicates are a host allowlist, a metacharacter blocklist, and quoting/`--` discipline. All three actions are also bot-free.

Tomasz can therefore open `validate-plugins/lib/common.sh` and see the safety predicates that every one of the three actions reuses. He should note in his report that the repository is deprecated and, according to its README, will be archived and then deleted.